A person using Claude can be held back by a five-hour window, by a weekly total, or, on certain plans, by a second weekly cap that applies only to Fable. These are the plan's usage limits: the five-hour session limit, the weekly limit, and the Fable-specific weekly limit. Verified Ultra accounts are the one exception to the session limit, although they still have a weekly limit. The Fable limit is present on some plans and absent on others.